Esther signs in to Claude Code through her company's Enterprise `/login`. She pressed Enter on a notice saying her session wasn't eligible, and now she wants to see the tokens spent checking her commands.

In auto mode, a classifier checks actions before they run, and in her session Claude Code sends those classifier requests itself. On v2.1.326 and later, with credentials such as an API key, cloud account, or Enterprise sign-in, they count in the `/usage` dialog in the terminal.

Esther runs `/usage` and finds the classifier's model under the `Usage by model` label. That model is Claude Sonnet 5 by default. The row also includes any other usage of that model, so if she used Claude Sonnet 5 for other work, the figure covers more than the classifier requests.